**SEP-2549 and long-lived SSE streams**

SEP-2549, the Model Context Protocol (MCP) proposal created 2026-04-09 that added a time-to-live (TTL) to list results, names HTTP-based transports as one motivation. On those transports, server notifications require long-lived SSE streams, and many clients and servers have trouble supporting them. The proposal's stated goal is to turn SSE streams into an optional optimization, so that protocol functionality is supported without them. A TTL lets a client decide when to re-fetch without relying on server-push notifications.